**Why a thinking block disappears on an older model**

A router might send most turns of a conversation to one Claude model and occasional turns to an earlier one, passing the full history each time. If the history contains thinking blocks written by Claude Fable 5.1 or Claude Mythos 5.1, the earlier model never receives them, because the API drops them. Keeping the turn on the originating model, or moving to a newer one, meets the condition for carrying them forward. This preserved thinking rule came with the September 1, 2026 release of both models.